Devon manages a health department's Windows devices through Intune. He has seen self-updating apps drop out of his installed counts before, and he was about to write his own check so that Claude Desktop would not do the same after its first update.

Anthropic has already done that work. It publishes install and detection scripts for Intune that deploy the Claude Desktop `.msix` package as a Win32 app. With those scripts, Intune continues to report the app as installed after Claude Desktop updates itself. For his Claude for Government rollout, Devon can drop the home-made check and start from the instructions at `https://downloads.claude.ai/releases/enterprise/intune/Claude-Intune-README.md`.